**Why a correctly pinned package still goes to a reviewer**

Pinning a registry package fixes its version, yet the package's own dependencies resolve at install time. The Claude plugin directory therefore always has a reviewer check a plugin that runs one. The hold applies to a launcher (a command that downloads and runs a package) with an exact version, as in `npx -y <package>@1.2.3`, and to `uv run` used with `--frozen` or `--locked`. Passing all remaining checks doesn't lift it. The report lists this as **Runs a pinned npx or uvx package**.